A wedding-planning agent on Claude Fable 5.2 has two audiences. Couples should see brief notes such as "Comparing venue dates" while it calls its tools. The support staff who debug odd recommendations also want a view of how the model reasoned.

The `thinking.display` setting serves both. On Claude Fable 5.2, the notes written between tool calls are progress updates, delivered in `thinking` blocks, and this setting decides what those blocks carry:

| Value | What comes back |
|---|---|
| `"updates"` (in beta) | Progress updates as text, with reasoning hidden |
| `"summarized"` | Progress updates and reasoning |

The couples' view fits `"updates"`, provided the team accepts a beta option. Sessions run by staff fit `"summarized"`. With either value, the interface renders the non-empty `thinking` blocks between `tool_use` blocks, and it should expect at most one progress update before each tool call.